**Limiting Claude Code to an organization's own hooks**

Out of the box, Claude Code runs hooks no matter which settings scope or plugin they come from. An organization that wants hook execution confined to the hooks it deploys changes that with one Boolean key, `allowManagedHooksOnly`. Putting `{"allowManagedHooksOnly": true}` in `managed-settings.json` activates the limit. The key belongs only in managed settings, so `~/.claude/settings.json`, `.claude/settings.json` and `.claude/settings.local.json` are not places for it. A value of `false` behaves like the unset default: hooks from all scopes and plugins run.